**Q: My aunt cleans houses and has an immigration question. I assumed Ask Aya would answer it like any other work question. Is that right?**

No, immigration is handled differently. Ask Aya is the Claude-based support tool from the National Domestic Workers Alliance (NDWA), and NDWA limits what it says on that subject. Laura Liibbe, the organization's senior director of product, told Anthropic: "On immigration, we've carefully guard-railed what Ask Aya answers and instead refer people to human entities we trust." A similar limit applies to legal matters. According to Liibbe, NDWA makes sure Ask Aya isn't giving significant input when someone might need an attorney.